Whenever a tool call is rejected, Yuki's Rust chatbot for a bike-rental shop exits with a vague message, and the clerk has to restart it.

The Rust version of the Model Context Protocol (MCP) "Build an MCP client" tutorial gives three error-handling practices. A rejected tool call goes back to Claude as a `tool_result` (the client's reply to a tool request) with `is_error` set, so that every `tool_use` (Claude's request to call a tool) gets an answer. Errors get context at the process, MCP and model API boundaries, as in `.context("Anthropic request failed")`. An individual query's error is reported without terminating the interactive session:

```rust
match self.process_query(query).await {
    Ok(response) => println!("\n{}", response),
    Err(err) => println!("\nError: {:#}", err),
}
```

The `{:#}` format prints the whole `anyhow` context chain on one line.